A design lead is tired of re-explaining the company's visual style and principles every time someone on the team starts a new conversation with an AI assistant, and the outputs keep drifting. Product managers and designers at Canva, the design and collaboration platform, address this with Claude's Projects feature, which they use to create reusable workspaces. According to Anthropic's customer story about Canva, they use Projects to maintain context about product design styles, principles and philosophies, so that outputs stay consistent. Teams build design knowledge repositories for Claude this way. Samantha Garrett, who heads Canva's internal AI Solutions team, described an effect beyond the design staff: "It's enabling people from non-design backgrounds to express concepts in a completely new way."